**`resources/` and `solutions/`**

`resources/` and `solutions/` are two directories in the Eval-Driven Agent Development workshop of anthropics/cwc-workshops. The first holds the agent and environment definitions, and every change to the agent is made there. The second holds solutions, which are evolved agent definitions. The workshop's CLAUDE.md tells Claude not to reference `solutions/` unless explicitly asked. Even after such a request, Claude does not deploy those agents directly. It copies their system prompt changes over to `resources/agent.yaml` and iterates on that agent.